A data engineer builds a reporting tool that only her coworkers use, and one of its libraries carries a license she has heard can force a company to publish its code. She asks whether she has to rip it out. The `/oss-review` skill in Anthropic's claude-for-legal ip-legal plugin rates copyleft as 🟢 Low, its lowest severity, when the deployment model doesn't trigger it, and its own example is a GPL library used internally only, with no redistribution.

Low also applies to a permissive license whose obligations are already satisfied. The rating depends on how the software is delivered, which is why the skill establishes the deployment model (SaaS, distributed binary, internal only or embedded) first. The same GPL library in a distributed binary would be Critical, and AGPL still triggers if users outside the company interact with the software over the network.